**I saw `computer_20251124` in a colleague's Haiku 5.5 code. Can I use it on the Claude API as my upgrade from `computer_20250124`?**

Your colleague is probably on Amazon Bedrock, which is the platform where `computer_20251124` also works with Claude Haiku 5.5. For the Claude API, use the replacement that applies generally: the `computer_toolset_20260801` toolset.

The migration for computer use on Claude Haiku 5.5 comes down to this:

- Take `computer_20250124` out of your requests.
- Put `computer_toolset_20260801` in its place.
- On Amazon Bedrock, you can choose `computer_20251124` as an alternative.

The new name begins with `computer_toolset_` instead of `computer_`, so changing only the date in the old string gives you the wrong identifier.